`customfield_NNNNN` is the form in which every custom field appears in the Jira Cloud REST API, with `NNNNN` as a placeholder for the field's number. The mapping between these identifiers and display names comes from `/rest/api/3/field`. The jira-api skill in `anthropics/claude-tag-plugins` adds a warning about which of the two to trust: a field's `id` is stable, but its display name isn't.

```
customfield_NNNNN
/rest/api/3/field
```